**Reply to a colleague whose tunneled connector lists no tools (Claude Enterprise)**

You wrote that the MCP tunnel shows **Ready** and asked what else could be wrong. Unfortunately, **Ready** doesn't tell us whether the tunnel client, the component that connects your install to the tunnel, is actually connected. Someone needs to check that connection directly.

First, confirm that the standard steps apply. An Owner or Primary Owner opens the tunnel's page from **Organization settings > Tunnels** in claude.ai (https://claude.ai/admin-settings/tunnels). A **Beta** badge, a **Beta token** or a missing **Connect tokens** section identifies a research preview tunnel, and for those the steps below hold only on release 3.0.0 or later. On anything earlier, you upgrade from research preview or contact your Anthropic account team.

Then follow the connector's request in this order, and stop where it breaks:

1. The tunnel client is connected.
2. The organization that holds the connector lists this tunnel under **Tunnels**.
3. The tunnel has a certificate. As long as its page reads **Needs certificate**, Claude sends it no requests.
4. The subdomain in the connector URL matches a route in each install. A request for an unknown name never arrives at the proxy, so a typo here stops it early. Either correct the URL or add the route.
5. The connector URL includes your MCP server's own path, for example `/mcp`.

The same sequence applies when adding the connector fails outright. Please send me the number of the first point that fails, along with the connector URL as you entered it.